One request with a large `limit` was how a boat-rental marketplace tried to pull its whole Claude history, but the Compliance API Activity Feed caps each response at 5,000 activities. A backfill loop that follows the cursor, an opaque string marking the position, reaches older entries page by page:

```text
cursor = stored_cursor
loop:
  if cursor is not null:
    page = GET /v1/compliance/activities?after_id={cursor}&limit=100
  else:
    page = GET /v1/compliance/activities?limit=100
  store(page.data)
  if page.last_id is not null:
    cursor = page.last_id
  if not page.has_more: break
persist(cursor)
```

Without a stored cursor, `after_id` is omitted and the walk starts at the newest activity. Each page is stored before the cursor moves, and a `null` `last_id` leaves it where it was. `persist(cursor)` runs only after the loop exits. Only `has_more` ends the loop, because a page can hold fewer than `limit` activities while more remain. After a 5xx, timeout or network error, retry with the same cursor.